**Q: One pod reads `1/2` under `READY`, but the tunnel client log has the lines I expected. Has my Helm MCP tunnel (Claude Enterprise, behind a forward proxy) passed verification?**

Not yet. On Helm, verification includes pod readiness as well as the log, and each pod has to show `2/2` under `READY` in this listing:

```bash
kubectl -n mcp-tunnel get pods -l app.kubernetes.io/component=gateway
```

A pod at `1/2` means the output differs from the expected result, whatever the log says. The full pass has three parts: `2/2` on every pod, `relay authenticated` lines that list your route names, and no `at capacity` line. If your install has another install name, use it in place of `mcp-tunnel`.